An accountant can only adjust a quarterly estimated tax figure if the assumptions behind it are visible. For that reason, Anthropic's Small Business plugin directs Claude to show its assumptions in every such output. The instruction, together with the underlying math, sits in `calculation-assumptions.md`, a reference file belonging to the plugin's tax-season-organizer skill in the anthropics/knowledge-work-plugins repository on GitHub.